# Agent Proxy and credential limits in Claude Tag

When Claude Tag acts in an outside tool from Slack, the credential is injected at the network boundary by Agent Proxy, outside the sandbox. Agent Proxy also decides whether a request is sent at all.

## Order of matching

The proxy works from the narrowest level outward. It consults the credentials and domain entries of the channel, then those of the workspace, then those of the organization. Inside any one level, it goes by priority.

## What gets blocked

A request is blocked when it matches no credential, no domain entry, and nothing in the environment's network access. GitHub API requests and git operations are the exception, because a separate GitHub proxy handles them. In an Anthropic-hosted environment, private IP ranges and cloud metadata endpoints remain blocked regardless of configuration.

## Narrowing a credential

A saved credential can be limited more tightly than its allowed websites. An admin with the **Owner** role or the **Claude Tag Admin** permission opens the connector's page from the **Claude's connectors** tab, finds the credential in the **Access from** table, and selects **Edit** from the row's **⋮** menu. Where the credential has an allow rule, the **Edit connection** dialog can restrict it by HTTP method and by path. A typical restriction permits `GET` and leaves out `DELETE`.

## When changes take effect

Edits to a credential or a domain entry start to apply within about a minute of saving. The change reaches threads already in progress as well as new ones, so an admin who removes `DELETE` from a credential doesn't need to ask anyone to open a fresh thread.